**I switched from Claude Sonnet 5.5 to Claude Sonnet 5.6 and never set effort. It's still `high` by default, right?**

No. Claude Sonnet 5.5 defaults to `high` effort, but Claude Sonnet 5.6 defaults to `medium`. A Claude API request that leaves the effort level unset therefore runs at a different level after the switch, and the API returns no error to tell you. If you want to stay at `high` on Claude Sonnet 5.6, set it explicitly.

Matching the label doesn't guarantee matching behavior, though. An effort level doesn't stand for the same amount of thinking on each model, so `high` on Claude Sonnet 5.6 is not equivalent to `high` on Claude Sonnet 5.5. Try several levels on your own tasks and choose from those results.